Host caching of UI resources explains why edits to an MCP-app widget may not appear even after the MCP server has been restarted. An MCP-app widget is the interactive UI that a server renders inline in chat, inside the host application's iframe. Anthropic's `build-mcp-app` skill, part of the mcp-server-dev plugin, lists the fix as fully quitting the host, with ⌘Q or Alt+F4, and relaunching it.